An equity analyst who does not write code wants to compare margins across a sector and see the result as a chart. She would rather not wait in the quant team's queue.

According to Anthropic's guide "The AI Investment Firm", some investment firms have built in-house analyst assistants on Claude for requests like hers. The analyst asks her question in plain English. The assistant writes the Python, builds the charts, and iterates on the analysis. The guide adds that systematic managers pair such an assistant with batch pipelines, which process their archives of filings, transcripts, and news and turn them into features, the inputs used in quantitative models. These assistants are tools that individual firms have built themselves, so whether the analyst has one depends on what her firm has built.